**Q: I'm exercising the healthcare contracts engine after a change. If I feed `find` one fake citation, only that row should be rejected and the rest of the batch kept. Do I have that right?**

That is the expected behavior. The contracts `verify` skill in anthropics/healthcare lists a core tool chain to drive after engine changes: `corpus_prepare` on a temp directory containing a .txt file, then `write runs/briefs`, then `find`, then `coverage`.

Test `find` two ways. Call it with valid citations in this shape and expect one citation per cite, each with `kind:"exact"`:

```
cites: [{doc_id, lines, has}]
```

Then pass a bogus `has` value. That row should be rejected while the batch stays intact.